A deploy window, in the fictional example ONCALL.md of Anthropic's oncall-kit, is derived from the release bot, which posts a start and a finish per service in `#releases` (the `deploys` binding). The window is open between a start and its finish. If a start has no finish, the window stays open for 30 min after the start in this example; the deploy is then assumed stuck, which is its own incident.